A solo developer of a real-estate listing writer wants one secret for everything. He tries the app's workspace-scoped API key on a script that lists organization members, and it fails. He then puts an Admin API key into the app, and text generation stops working.

Claude Platform keeps these jobs apart. Workspace-scoped API keys do not work on Admin API endpoints, which manage the organization under `/v1/organizations/*`. The one exception is `GET /v1/organizations/me`, so success on that call says nothing about the others.

The limit runs the other way too. An Admin API key (`sk-ant-admin...`) doesn't work on the Messages API, and neither does a token whose only scope is `org:admin`.

His setup therefore keeps two credentials: the workspace-scoped key for the app's Messages API calls and the Admin API key for the member script. Each process can read its own value from `ANTHROPIC_API_KEY`.